A construction-estimating tool uploads building specifications to Claude Platform as stored files. Months into the project, a developer wonders whether the old uploads vanished when their requests finished or are still held by Anthropic.

Uploads to the Claude Files API (`/v1/files`) stay until one of two things happens: the file is explicitly deleted, or it reaches its configured expiration. Finishing a request is not one of those events. To clear the old specifications, the developer deletes them or lets their configured expiration pass.

The Files API is marked "No" for both zero data retention (ZDR, covering Legacy ZDR and Enterprise Frontier Safeguards ZDR) and HIPAA readiness. An organization with ZDR should not count on the API to block an upload. Data handled by the Files API falls outside the ZDR arrangement and follows the delete-or-expire rule instead.